**Checking `role` on `Anthropic.MessageParam` in TypeScript SDK v1**

`Anthropic.MessageParam` in the Anthropic TypeScript SDK v1 is a union of user, assistant and system message types for the Claude API. Code handling a message of any role has to check `role` before replacing or adding content blocks, and before reading `clear_at` or `output_config`, which in `beta` exist only on the system type. Here `message` may have any role and `blocks` is the new content:

```typescript
const copy: Anthropic.MessageParam =
  message.role === "system" ? message : { ...message, content: blocks };
```